**Plugin scan stuck on `processing`. Re-upload?**

*Claude Plugins API. My version's `content_scan` has said `processing` for longer than I'm willing to wait. Should I send the same files again to kick it?*

No. While the content scan of a plugin version is still `processing`, do not upload the same files again. Leave the version as it is and check the scan again later. Choose a time limit of your own for this, for example 15 minutes. If you have reached that limit several times and the scan still reads `processing`, contact support. Should a later read come back with a different result, stop waiting and handle the result that you now see.